**`tool_use_id`: linking a result to its call**

`tool_use_id` is the field of a `tool_result` block that repeats the `id` of the `tool_use` block in which Claude requested a client-side (application-run) tool. With the Claude API in Python, two messages are appended in order: Claude's own response as an assistant turn, then the result inside a user turn.

```python
messages.append({"role": "assistant", "content": response.content})
messages.append(
    {
        "role": "user",
        "content": [
            {"type": "tool_result", "tool_use_id": tool_use.id, "content": f"{result}"}
        ],
    }
)
```